The science reference of the `k12-lesson-differentiation` skill, part of the anthropics/k12-teacher-skills repository, limits what a URL fetch accomplishes. Fetching a lesson that a teacher has linked completes Step 1 only and does not replace standards grounding. Claude is told to continue to Step 2, "Ground in standards". The reference counts skipping Step 2 after a URL fetch as the same critical failure as skipping it for an uploaded lesson.